Callers to a car-repair diagnosis chat often say "try what you suggested a minute ago," so the latest exchanges must survive exactly as written. The older history can be condensed, but not while a mechanic is waiting for a reply.

On-demand compaction fits these constraints. Added to the Messages API on the Claude API on September 14, 2026, in beta with the `compact-2026-09-04` header, it returns a signed `compaction` block summarizing the messages sent with the top-level `compaction` parameter.

The developer chooses when to compact, for instance between repair jobs. The request can run in the background, so the mechanic isn't held up. Recent turns can be kept word for word after the summary: the block goes first, in place of the older messages, and the latest exchanges follow it. On models with preserved thinking, the thinking in those kept turns can stay valid.